**A colleague says the only rigorous way to score a Claude conversation is reply by reply. True?**

No. A multi-turn eval has three possible grading targets: the final response only, each assistant turn independently, or the trajectory as a whole. The default is to grade the conversation outcome, and per-turn grading is for when you explicitly want it.

Reply-by-reply scoring has a blind spot. Suppose a troubleshooting assistant misidentifies the user's printer in turn two, then gives clear, well-formed setup steps for that wrong printer in turn five. Turn five looks fine alone but is downstream of the earlier mistake, so a per-turn grader marks it "good" while the conversation failed. Pin down which target you are grading while you scope the eval.